# Briefing: use restrictions on disclosed documents in the litigation-legal chronology skill

**Subject.** The chronology skill in the litigation-legal plugin of Anthropic's anthropics/claude-for-legal repository builds litigation timelines from documents. Documents obtained in legal proceedings can carry limits on how they may be used, so the skill includes a check that comes before work on any set of litigation documents.

**The question.** The skill instructs Claude to ask: "Were any of these documents obtained through disclosure or discovery in legal proceedings?"

**What the skill says about each jurisdiction when the answer is yes.**

- *England and Wales.* Citing CPR 31.22, the skill states that documents obtained through disclosure come under the implied undertaking, which confines their use to the purpose of the proceedings in which they were disclosed. It lists three exceptions: the court grants permission, the disclosing party consents, or the document has been read in open court. In the skill's account, putting such documents to use in a different matter, for a different claim or for a commercial purpose without permission is a contempt.
- *United States.* The skill says that protective orders and Rule 26(c) may impose similar restrictions, and its instruction is to check the order.
- *Elsewhere.* The skill says that similar restrictions commonly apply in other jurisdictions, and that the local rule should be checked.

**The confirmation sought.** The user is asked to confirm: "This use is within the proceedings in which the documents were disclosed, or I have permission / consent, or the documents are now public."

**If no confirmation is given.** The skill calls for a warning flag stating that disclosed documents may be subject to use restrictions and that the user should confirm the use is permitted before going further.